# The Life of a Project Entry in Productivity Plugin Memory

Under the memory-management skill of Anthropic's productivity plugin (GitHub repository anthropics/knowledge-work-plugins), a project's record can move between two tiers over time. One tier is `CLAUDE.md`, the short hot cache that is checked first, and the other is the `memory/` directory, which holds everything. The stages below use Phoenix, the skill's made-up database migration project.

**Stage 1: Initialization.** The user runs `/productivity:start`. The command scans chat, calendar, email and documents, extracts people and projects, and begins building the glossary.

**Stage 2: Recording.** When the user asks Claude to remember a project, the skill directs it to create or update `memory/projects/{name}.md`. Codenames and informal names are captured at this point, so both "Phoenix" and "the migration" are saved. If the project is current, it is also added to Active Projects in `CLAUDE.md`.

**Stage 3: Promotion.** As the work proceeds, related terms and people may come up often. The skill's rule is to promote a term or person to `CLAUDE.md` when it is used frequently or forms part of active work.

**Stage 4: Demotion.** Completion of the project is one of three triggers for demotion, which means keeping an item only in `memory/`. The other two are a person ceasing to be a frequent contact and a term becoming rarely used. The skill's stated purpose for this cycle is to keep `CLAUDE.md` "fresh and relevant".

**Stage 5: Retention.** Phoenix is now historical. Its line is removed from `CLAUDE.md`, but its records stay in `memory/` and are not deleted.